**`text_stream` isn't there on my `messages.create()` result**

*Copied a loop over `.text_stream` from an example, but my call is `client.messages.create(..., stream=True)`. Doesn't work. Wrong attribute name?*

The name is right, but the call is the wrong one. In the Anthropic Python SDK, `text_stream` and `get_final_message()` belong to the stream returned by the `messages.stream()` helper. Passing `stream=True` to `messages.create()` is the low-level form, which hands you only an iterator of raw events and accumulates no final message.

Change the call and both become available:

```python
with client.messages.stream(
    model="claude-opus-5-6",
    max_tokens=64000,
    messages=[{"role": "user", "content": "Write a haiku about rain"}]
) as stream:
    for text in stream.text_stream:
        print(text, end="", flush=True)
    message = stream.get_final_message()
```

`text_stream` gives Claude's text in pieces, and `get_final_message()` gives the accumulated message.